**Q: Looking at the S&P Global funding-digest skill's starter companies, they seem mostly American. Am I right, and what happens with a Europe-only or very niche request?**

You are right. The skill's Sector Seed Companies Reference, in anthropics/financial-services, says its seed lists skew toward US-based companies. For geographic filtering, such as Europe or Asia, it calls the competitor expansion step especially important. That step uses `get_competitors_from_identifiers` to widen the set of companies beyond the seeds. Niche requests are handled differently: when a sub-sector isn't listed in the reference, the skill tells Claude to ask the user for 2–3 example companies and use those as seeds.